A team building a recipe-planning agent on Claude in Amazon Bedrock (`bedrock-mantle`) wants to define brand-new tools mid-chat and to summarize old turns with Claude Mythos 5.1. The developer keeps searching for a way to do both without disturbing earlier reasoning.

Under preserved thinking, replayed `thinking` blocks are checked against the conversation before them. The append-only forms for these two changes come from betas. Defining a tool inside a message (`inline-tools-2026-09-15`) is not documented for this platform. The thinking-preserving form of on-demand compaction (`compact-2026-09-04`) should be treated as unavailable for Claude Mythos 5.1 on Amazon Bedrock.

Where such a beta is unavailable, the matching history change has no append-only form. Two approaches remain: measure the effect of making the edit and decide whether to accept it, or freeze the content and replay it unchanged on later requests.